`.brand-mark` is the monogram in the header of HTML artifacts produced by Anthropic's Small Business plugin. It shows two letters, initials drawn from the business name, set in the `--font-display` typeface with `--accent` text on an `--accent-soft` background. The plugin's artifact style guide keeps it the same shape on every page. In the guide's example header, the business Ridgeline Mechanical gets the mark "RM":

```html
<div class="brand-mark">RM</div>
```